The Synapse.org connector, Sage Bionetworks' integration for biomedical data on Synapse, takes three steps for an individual Claude user to set up. First, the user opens Synapse.org in the connectors directory. Second, they connect it to Claude. Third, they follow the instructions shown to authenticate, signing in with their Synapse.org account.